**Which Claude app in Slack remembers and acts on its own**

Memory and proactive work separate the two generations of the Claude app in Slack. The retired Legacy generation offered neither one. In the newer generation, memory is kept per channel, workspace notes are shared from public channels, and proactive work takes the form of channel watching and routines (scheduled or run-once tasks). The generation with these abilities is Claude Tag.